**My folder is called "Design Docs". I put quotes around the path like in a shell, so why won't the CLAUDE.md import work in Claude Code?**

Quotes are the problem. For `@` imports in CLAUDE.md, Claude Code's persistent instruction file, a quoted path isn't imported at all. Adding backslashes inside the quotes doesn't help, since a path wrapped in quotes fails either way. Remove the quotes and place a backslash in front of each space:

```text
- API conventions @Design\ Docs/api-conventions.md
```

That line loads `api-conventions.md` from the folder named `Design Docs`. A path with several spaces needs a backslash before every one of them.